**Worked Example: Reviewing and Editing a Campaign with the Realize Plugin**

Suppose an advertiser wants to look over a Realize campaign, check which audiences exist, and then pause the campaign. The Realize Plugin, from the Claude plugin marketplace, has a component for each stage, as described in its listing.

**Stage 1: resolve the account.** The work begins with `accounts`, which finds the Realize accounts and records the `account_id`. Every other Realize MCP tool needs this identifier, so no campaign query or report query should come before it.

**Stage 2: look at the campaign.** Once an `account_id` has been resolved, the advertiser asks to see the campaigns. The `campaigns` component lists them and inspects them, together with their creatives/items.

**Stage 3: check what is available.** The advertiser next asks, "What audiences are available?" A question of the form "what X is available" belongs to `discovery`, which is also the component to use when someone needs an opaque ID. Besides audiences, it looks up targeting metadata, publishers, conversion rules, time zones and CTA (call to action) types.

**Stage 4: make the change.** Finally the advertiser says to pause the campaign. This is a write-intent request, meaning that it asks for something to be changed, and any such request activates `manage-campaigns`. Create, edit and pause/resume are among the triggers that the listing names. The component works through the Realize MCP write tools, and it can create and update campaigns, native and display items, and account-level conversion rules.